**The `claude gateway listening on` line**

Claude apps gateway, the self-hosted service that sits between Claude Code clients and an organization's model provider, writes a `claude gateway listening on` line to stderr when it starts successfully. On a fresh database, this line comes after the config load entry, the migration lines and a startup banner:

```text
[gateway] 2026-06-10T17:03:21.512Z info claude gateway listening on http://0.0.0.0:8080
```

If the process exits before that line appears, boot did not finish, and the last line of stderr names the problem.